**Can sandbox code really leak data through ping?**

*A colleague claims our agents could send data out with ping even though egress is locked down. We self-host Claude Managed Agents on k3s. Is that a real concern?*

Your colleague is right. Certain Kubernetes network plugins let pings bypass network policies, and kube-router in k3s is one of them. On such a cluster, code running in a sandbox can put data in a ping and send it to any address.

Changing `egress.mode`, the setting in `cma-values.yaml` that defines what sandboxes can reach, doesn't help: the gap exists in `closed`, `gateway` and `publicInternet` alike. Test it by pinging one sandbox pod from another. If the ping is answered, drop echo requests with `iptables` and `ip6tables` rules on each sandbox node.